**Why the outer session sees scores only**

The result that counts after tuning a Claude-powered app on an eval is the test-set gain over the starting point, and that figure is compromised if test content shapes the edits. For this reason the session coordinating the hill-climbing loop leaves transcripts unopened and relies on scores alone to pick changes. Proposals come from a subagent exposed solely to train cases, which leaves held-out material no route into them. This division of labor is called the data-isolation guarantee.